An admin who wants a single default permission mode across an organization using Claude Code can pin it in managed settings, and the setting for that is `defaultMode`. A different need is removing auto mode altogether, auto mode being the option in which a classifier checks tool calls in place of permission prompts. For switching it off completely, the admin uses `disableAutoMode`. Anthropic named both in its August 7, 2026 article announcing auto mode as the Claude Code default for Pro, Max, Ultra, and Team plans.